**Decision guide: matching an ads task to a skill in Automations.app's Ads Reporting & Optimization plugin**

The Claude marketplace plugin Ads Reporting & Optimization - Automations.app divides advertising analysis into named skills, and their descriptions say which primary task each one serves. Five of them are matched to their tasks below.

**Is the main job a cross-channel scorecard?** The fit is `ads-cross-channel-scorecard`. It has Claude use deduplicated comparable spend plus source-labeled outcomes.

**Is the main job recommending how to allocate budget?** That belongs to `ads-budget-allocation`, whose description reads, "Use mature, comparable economics and business conversion value."

**Is creative performance the question?** Turn to `ads-creative-review`. Variants are to be compared with comparable audiences, objectives, bidding, placements, dates and traffic.

**Does a conversion event need checking?** The skill for conversion event QA (quality assurance) is `ads-conversion-event-qa`. Claude is told to map the business milestone to the exact platform and first-party event. It must also tell four things apart: initiation, successful completion, test traffic and unique conversion.

**Is the issue attribution?** With `ads-attribution`, Claude records the attribution window and model per platform. It then keeps five kinds of figure separate: clicks, views, modeled results, conversions by interaction date and conversions by conversion date.

The word "comparable" recurs in three of these descriptions. The scorecard skill applies it to spend, the budget skill to economics, and the creative skill to the conditions under which variants are compared.